Two kinds of object, each with the same four actions, account for the eight ways to manage skills over HTTP on Claude Platform. One object is the skill, and the other is a version of a skill. Either can be created, listed, retrieved individually or deleted. Creation uses `POST`, listing and retrieval use `GET`, and deletion uses `DELETE`. Every path begins with `/v1/skills`, and the version paths continue with `/{id}/versions`. Together these operations form the Skills API.